**Briefing: What a `/debug` Session Produces**

*Subject:* the output of the debug skill in the Engineering plugin, part of Anthropic's knowledge-work-plugins GitHub repository.

**The deliverable.** The skill's output template is a markdown document titled "Debug Report", followed by a summary of the issue. It has four parts. Reproduction lists what was expected, what actually happens, and the steps to reproduce. Root Cause explains why the bug occurs. Fix states the code changes or configuration fixes needed. Prevention names a test to add and a guard to put in place.

**The work behind Root Cause.** The skill's third step, Diagnose, directs Claude to form hypotheses and test them and to trace the code path. Its target is the root cause and not just the symptoms, which matches a report heading that asks why the bug occurs.

**The work behind Fix and Prevention.** The fourth step, Fix, has three tasks. A fix is proposed with an explanation. Side effects and edge cases are considered. Tests are suggested to prevent regression, that is, to keep the bug from coming back. Those suggested tests correspond to the Prevention part of the report.

**Follow-up in a tracker.** An additional output depends on a connected tool. If a project tracker is connected (the skill's placeholder for it is `~~project tracker`), Claude is instructed to create a ticket for the fix once the fix is identified. With the same connection, it also searches the tracker for related bug reports or known issues.